A garden design app has a long onboarding questionnaire, and its server starts a new session at login. People who register while adding its connector in Claude finish the questions, but the server no longer knows which connection they were making.

Two rules of signing in with Claude (beta) apply. The connector's authorization server keeps Claude's request, the authorization request asking for account access, in the browser session. A server that resets the session at login must carry that saved request over to the new session.

The second rule concerns time. Sign-up steps for a new account, if the product has any, are shown in the same browser session. They should be short because Claude's request lasts 30 minutes, so the garden app trims its questionnaire for this flow.